# Exercise: Counting Lookback Positions in Two Claude API Agent Turns

In Claude API prompt caching, a `cache_control` marker (a breakpoint) looks back no more than 20 positions for an existing cache entry. This exercise applies that limit to a research agent whose code marks only the final block of each turn.

**Turn A.** The agent issues 30 search calls in parallel. The transcript gains 30 adjacent `tool_use` blocks, followed by 30 adjacent `tool_result` blocks. How many positions do these 60 blocks use?

**Turn B.** The agent follows links one at a time for 12 rounds. Each round adds one `tool_use` block and then one `tool_result` block. How many positions do these 24 blocks use?

**Answer A: two.** On the Claude API, consecutive `tool_use` blocks collapse into one position, and consecutive `tool_result` blocks collapse into another. The tool traffic leaves the previous request's entry within reach.

**Answer B: 24.** The two block types alternate, so every run is one block long and nothing collapses. That exceeds 20, so the next breakpoint gives up before reaching the earlier entry and misses silently. A turn with many text or image blocks can overflow the window in the same way.

**Repairing turn B.** Either of two placements works:

1. Add an intermediate breakpoint roughly every 15 positions through the long turn.
2. Put the marker on a block that lies within 20 positions of the last block cached in the previous turn.

The smaller turn is the one that loses the cache here, because the limit depends on positions and not on the raw block count.